Schema validation of a strict tool call (a call to a Claude API tool with `strict: true`) doesn't establish that the call is complete. A response that ends at a stop sequence, a refusal, or the context window limit can keep a cut-off call if that call matches the schema, and a value inside it can be incomplete. Execution should depend on the stop reason. In this Python sketch, `execute_calls` is your own function:

```python
if response.stop_reason == "tool_use":
    execute_calls(response)
else:
    print(f"Tools not run: {response.stop_reason}")
```